To see whether a customer-owned bucket is `pending_configuration`, `available`, `active`, or `draining` without opening the Claude Console, ask the Admin API. For Enterprise Frontier Safeguards (EFS, beta), the value lives on the bucket's External Storage, meaning Anthropic's record of the bucket and not the bucket itself. In the Anthropic Python SDK, read `storage.status.type` after calling `client.beta.organization.external_storage.retrieve`:

```python
client = anthropic.Anthropic()

storage = client.beta.organization.external_storage.retrieve("estrg_01SDCCSbTxrXDpWc1phhtcfK")
print(storage.status.type)
```